What changed in a memory, who changed it and when can all be read from one record on Amazon Bedrock. `operation` gives the kind of change and `path` the memory's path at that write. `created_at` and `created_by` give the time and the author. `content`, `content_sha256` and `content_size_bytes` describe the text, while `redacted_at` and `redacted_by` cover redaction. `id`, `memory_id` and `memory_store_id` identify the record, its memory and its store. This record is the object with `type: "memory_version"` that the Claude API's beta List Memory Versions endpoint returns.